The Gusto plugin for Claude, which links Claude to a Gusto account, goes beyond querying and analyzing data: it also lets customers run payroll in Claude. That ability carries a condition. Its Claude marketplace listing says, "Eligible customers can also run payroll in Claude," so the feature is limited to customers who are eligible and is not offered to every user of the plugin.